OpusClip, the Claude marketplace plugin for turning long videos into short clips, includes tools for reading clips and for editing them. Among its listed tools are `opusclip_list_clips`, `opusclip_describe_clip`, `opusclip_get_transcript` and `opusclip_get_editing_script`. The OpusClip list also has `opusclip_apply_editing_script` and `opusclip_create_censor_job`.